**Clearing a Claude Managed Agents session budget from PHP: is it just a null argument, as in Python?**

PHP sends the null through request options. Each SDK for Claude Managed Agents (beta) has its own form for the session update that removes the budget:

| SDK | Removal |
| --- | --- |
| PHP | `requestOptions: ['extraBodyParams' => ['budget' => null]]` |
| Python | `budget=None` |
| TypeScript | `budget: null` |
| Ruby | `budget: nil` |
| C# | `Budget = null` |
| Java | `.budget(Optional.empty())` |
| Go | `Budget: param.NullStruct[anthropic.BetaManagedAgentsBudgetLimitParam]()` |
| Rust | `.budget(Nullable::Null)` |
| CLI | `--budget null` |

Whichever you use, the removal is irreversible: that session will not accept a budget again. Work that had paused at the cap resumes automatically once the budget is gone.